**The /goal command in Claude Code**

`/goal` sets a completion condition for a Claude Code session. You describe what "done" looks like, and Claude keeps working across turns until a fast evaluator confirms the condition is met, rather than stopping the first time it thinks it has finished. One constraint is important: the evaluator only reads the transcript. The condition therefore has to be checkable from output Claude actually produces, such as the results of a test run.